**Breaking down usage and cost by Project in Python**

An administrator who wants usage or cost figures narrowed to one claude.ai Project, or grouped by Project, can use the usage and cost reports through the Anthropic Python SDK. Filtering and grouping along that dimension arrived on 2026-12-10 in version 2.20.0. That version added the same two operations for Project tags, together with Admin API support for the Project tags themselves.